Logging the tier that served each call takes one extra line in a Python application built on the Claude API. This example asks Claude Opus 4.8 for a summary, permits Priority Tier (the legacy prioritized tier, limited to organizations with an existing commitment) with standard as the fallback, and prints the outcome. The Python SDK takes the permission as `service_tier="auto"` and returns the assigned tier in `message.usage.service_tier`.

```python
import anthropic

client = anthropic.Anthropic()

message = client.messages.create(
    model="claude-opus-4-8",
    max_tokens=1024,
    messages=[{"role": "user", "content": "Summarize how tides work."}],
    service_tier="auto",
)
print("Assigned tier:", message.usage.service_tier)
```